Scrolling through log output after stripping a permission from a test account, an engineer on a print shop's job-queue tool can't tell what counts as a pass. Her agents come from a self-hosted Claude Managed Agents deployment, and they get tokens for the MCP server from Keycloak through signed workload authorization grants.

The text to find in the session's deployment log is `did not accept`. Two realm tests must produce it:

* **Role removal:** remove a single role from the test agent's user, then call a tool that needs that role. Do this for each role, one at a time.
* **URL change:** change the MCP server's URL in every scope's mapper, then call a tool.

An agent that lacks a role still gets a token from Keycloak, and only the audience and scope checks stop it. She undoes each change afterward, and the same call must work again.